A Zoom Video SDK app has to respond when people enter or leave a session. For an arrival, the Zoom plugin's Video SDK skill, `build-zoom-video-sdk-app`, says to check `bVideoOn`. For a departure, it detaches that person's video using the user ID in the event payload.

```javascript
client.on('user-added', (payload) => { /* check bVideoOn */ });
client.on('user-removed', (payload) => { stream.detachVideo(payload.userId); });
```

The arrival event is named `user-added` and the departure event is named `user-removed`, and the skill treats listening for each of them as required.